**Refactoring recipe: four mid-conversation edits rewritten to keep the Claude API prompt cache (Python)**

An agent loop that mutates earlier parts of its request loses cached prefix. Each edit below has an append-only form, and availability differs per form.

**1. Tools.** Adding or removing a top-level tool definition invalidates the tools, system and messages caches on every model. Send `tool_addition` / `tool_removal` blocks in a system message inside `messages[]` instead. This needs the beta header `mid-conversation-tool-changes-2026-07-01` or `inline-tools-2026-09-15`, works only on supported models, and is not available on Claude Sonnet 5.

**2. Instructions.** Leave the top-level system prompt alone and append a system message after the cached prefix. Supported models, such as Claude Opus 5.6, need no beta header.

```python
messages.append({"role": "system", "content": "Reply in bullet points from now on."})
```

**3. Effort.** A top-level `effort` change always drops the messages cache, and it drops tools and system too on models that render the thinking configuration ahead of them. Behind `mid-conversation-output-config-2026-07-01`, append this instead:

```python
messages.append({"role": "system", "content": [],
                 "output_config": {"effort": new_effort}})
```

It works on Claude Fable 5.2 and 5.1, Claude Mythos 5.2 and 5.1, Claude Opus 5.6, 5.5 and 5, Claude Sonnet 5.6 and 5.5, and Claude Haiku 5.5 (thinking on only). On other models, pin `effort` per route.

**4. Reminders.** Injecting a reminder and deleting it on the next request rewrites history. The form that needs no beta is a text block after the `tool_result` blocks in the user message, kept permanently along with all earlier copies.

```python
messages.append({"role": "user", "content":
    tool_result_blocks + [{"type": "text", "text": reminder}]})
```